**My MCP chatbot sometimes shows a blank or half-finished answer as if nothing went wrong, and I'm worried a query could keep calling tools forever. What am I missing?**

Two safeguards that a Model Context Protocol (MCP) client calling Claude should have. First, check `stop_reason`, the response field that says why Claude stopped, so a cut-off or refused reply isn't mistaken for a complete one. A value of `max_tokens` means the reply was cut off, and `refusal` means Claude declined to answer.

Second, cap the tool loop so a query that never settles still returns. The TypeScript client in the "Build an MCP client" tutorial compares its loop counter with a constant:

```typescript
if (turn === MAX_TOOL_TURNS) {
  finalText.push(`[Stopped after ${MAX_TOOL_TURNS} tool-use turns]`);
  break;
}
```